Is the new model working harder than a product description needs, or not hard enough for a tricky comparison table? The developer of a furniture catalog generator can't tell from a single trial run after switching to `claude-opus-5-6`.

The setting to experiment with is the effort level. Testing several effort levels is a step in the Claude Opus 5.6 migration checklist for all starting models, so even a move from Claude Opus 5.5 includes it. The developer runs the same sample products at several levels in a development environment and compares the output.

An old setting may not carry over silently. The default effort on Claude Opus 5.6 is lower than on Claude Opus 5, 4.8 and 4.7. Code from Claude Opus 5, 4.8, 4.7, 4.6 or 4.5, or from Claude Sonnet 5.5 or 5, should also set the effort level explicitly.